**Someone else's secret may sit behind a duplicate Claude Tag credential**

Changing a credential you didn't create risks losing a secret that can't be restored. That risk applies when the Claude Tag API, a beta limited to Claude Enterprise organizations, refuses your request with `409` because a credential in the Bundle already has your `allowed_hosts` and `path_prefixes`. Take the ID from `error.details.credential_id` and read that credential first. The exception is a resent add request, where the duplicate is usually your own from the first try and can be left alone. The code is `credential_already_exists`.